The Claude Opus 5 to Claude Opus 5.5 migration cuts the price from $5 / $25 to $4 / $20 per million input / output tokens, with cache reads at $0.20. The 1M context, 128K output, tokenizer and feature set stay the same. Four changes break Claude API code: thinking can't be disabled, leaving effort (default `medium`) as the only control; forced `tool_choice` returns a 400; thinking blocks are tied to the model and the conversation; and computer use needs the `computer_toolset_20260801` toolset.